A shared rate limit group on the Claude API, such as Claude Fable 5.1 with Claude Fable 5, pools the requests, input tokens and output tokens allowed per minute (RPM, ITPM and OTPM). Any limit increase or workspace rate limit is pooled as well. The pooling stops at ramp limits, which cap how fast token usage on a model can grow: every model keeps its own, so heavy traffic should shift between models gradually.